A team running on Azure, Google Cloud, Heroku or Render that wants to migrate away from that platform will find those four names in one plugin's entry in the Claude marketplace on claude.com. That entry states that the plugin can carry out a migration from them. The plugin is AWS Startup Advisor, described there as an AWS Startups Solutions Architect placed in the user's coding assistant.